A build engineer inherits a script that converts sound files for the company's Windows video app and wants to know which options are safe to change. The script prepares audio for a Zoom Video SDK virtual microphone with a line like this:

```cmd
ffmpeg -i input.wav -f s16le -ar 32000 -ac 1 output.pcm
```

The Zoom plugin's "Send Raw Audio" example, in anthropics/knowledge-work-plugins, identifies three key FFmpeg flags here. `-f s16le` produces 16-bit signed little-endian PCM. `-ar 32000` sets the sample rate to 32000 Hz, which is required. `-ac 1` makes the output a single mono channel. Together they match the format the example specifies for injected audio: uncompressed PCM, 16-bit signed, little-endian, mono, 32000 Hz. The engineer leaves all three as they are.